An external key is what the Claude Platform Admin API calls a customer-managed encryption key (CMEK). For that reason, the encryption key events in organization webhooks (beta, Claude API) use the prefix `external_key`. Anthropic sends `external_key.failed` when your key management service (KMS) keeps refusing its use of a key, as happens when someone disables the key or removes Anthropic's access. Once that event has gone out, `external_key.recovered` follows if the key works again when Anthropic uses it.